**LetsFG's flight history check**

Among the steps that LetsFG performs when a user asks Claude for flights is a look at each flight's history. According to the plugin's Claude marketplace listing, LetsFG checks two things: the flight's on-time record over its last 14 departures, and how often the flight is cancelled. This is the fourth of five steps, coming just before LetsFG presents its picks.